**Budgeting features when Claude is connected to PocketSmith?**

PocketSmith Complete Access, the Claude marketplace connector that gives Claude full access to live data in the PocketSmith personal finance software, covers several budgeting tasks. You can review budget performance, analyze spending trends across periods and find recurring expenses. It also gives you access to monthly reviews and financial health snapshots. You request these in plain language. PocketSmith groups them under "Keep your budget in check," and the connector's listed tools include matching names such as `get_budget`, `get_budget_summary`, `find_recurring_expenses` and `financial_health_snapshot`.